A consultant who sells to online retailers types "heads of marketing at e-commerce companies in Europe" and wonders how that loose phrase becomes something a company database can search.

In the Apollo plugin, the `/apollo:prospect` skill tells Claude to extract structured filters from the ideal customer profile (ICP) description. Four of them describe companies:

- Industry or vertical keywords go to `q_organization_keyword_tags`.
- Employee count ranges go to `organization_num_employees_ranges`.
- Company locations go to `organization_locations`.
- Specific domains go to `q_organization_domains_list`.

In the consultant's phrase, "e-commerce" is an industry keyword and "Europe" is where the companies are. Had he added a headcount range or named particular company domains, those would map to the other two filters. The job title is handled separately, as a person filter.